# The tech-debt skill in Anthropic's Engineering plugin

Among the plugins in Anthropic's GitHub repository anthropics/knowledge-work-plugins is Engineering, a software engineering plugin designed primarily for Cowork, Anthropic's agentic desktop application, that also works in Claude Code. One of its skills, named `tech-debt`, is defined in the file `engineering/skills/tech-debt/SKILL.md`. The skill's stated purpose is to "systematically identify, categorize, and prioritize technical debt."

## When the skill applies

The skill's description tells Claude when to use it. Four phrases are named as triggers:

- "tech debt"
- "technical debt audit"
- "what should we refactor"
- "code health"

The description also covers requests by topic. A user who asks about code quality, refactoring priorities or a maintenance backlog falls within the skill's scope even without typing one of the four phrases.

## How the skill divides technical debt

The categorizing step rests on a table with six types of debt. Each row gives the type's name, a few examples of it, and the risk associated with it. The six types are:

1. Code debt
2. Architecture debt
3. Test debt
4. Dependency debt
5. Documentation debt
6. Infrastructure debt

This list reaches well past source code. Only the first type carries the word "code" in its name, and the remaining five concern system structure, tests, third-party libraries, written knowledge, and the way software is deployed and monitored. An audit that follows the tech-debt skill therefore has a category for problems found in each of those areas, and the items that it finds then move on to prioritization.